A user does not have to upload data to get a real file out of Claude. According to Anthropic's announcement of September 9, 2025, Claude can also research information or build a file from scratch, and uploaded data is one starting point among these three. In each case the output is an actual file that follows the user's instructions. Anthropic calls this capability file creation.